Comparing message text was the first attempt at filtering repeats in a real-estate listing writer: after a reconnect, anything matching an earlier paragraph was dropped, along with legitimately identical lines. Claude Managed Agents events carry an `id`, which makes a better key.

With the Java SDK's event stream already open, put every past event's id into a `HashSet<String>`. Because `add` returns false for a value already present, one line both records new ids and skips known ones.

```java
var seenEventIds = new HashSet<String>();
for (var past : client.beta().sessions().events().list(session.id()).autoPager()) {
    Optional<Map<String, JsonValue>> obj = past._json().orElseThrow().asObject();
    seenEventIds.add(obj.orElseThrow().get("id").asStringOrThrow());
}
for (var event : stream) { // Java SDK 3.3.0+
    Optional<Map<String, JsonValue>> obj = event._json().orElseThrow().asObject();
    if (!seenEventIds.add(obj.orElseThrow().get("id").asStringOrThrow())) continue;
    // handle the new event
}
```

Here `stream` comes from `client.beta().sessions().events().streamStreaming(session.id())`, and `JsonValue` is `com.anthropic.core.JsonValue`.